Self-hosted Claude Managed Agents is the form of Claude Managed Agents that runs on your own server. Access is granted by request, and the request goes to your Anthropic account team. If you belong to a Claude Console organization that already has access, you can sign in to the Claude Console at https://platform.claude.com and switch to that organization.